**Does working on an MCP extension stop us from building a competitor?**

*My company may co-develop an official Model Context Protocol extension with rivals. Are we locked in afterward?*

No. The antitrust terms of SEP-2133, the MCP extensions proposal created 2025-01-21, have extension developers acknowledge four things: they may compete with other participants, they have no obligation to implement any extension, they are free to develop competing extensions and protocols, and they may license their technology to third parties, competing solutions included. An extension's official status creates no exclusive relationship. The people who maintain extension repositories act in an individual capacity and use their best technical judgment. SEP-2133 is Final and preserves these terms as accepted, so changes made after finalization are not shown in it.